**MDM says the profile is delivered, but Claude Desktop's config window is still editable on our Macs**

*There's no error anywhere, so a typo can't be the cause, right?*

A typo can be the cause. On macOS, Claude Desktop on third-party (3P) reads managed keys from the profile by name, and it silently ignores a misspelled key without reporting an error. If **Developer → Configure Third-Party Inference…** still opens editable, no recognized key reached the app, whatever delivery status your MDM (mobile device management) tool shows. Check the spelling of each key name in the profile. The exception is a profile that deliberately sets only app-behavior keys, where an editable window is expected.